**Which addresses will the Claude Enterprise MCP tunnel proxy forward to out of the box, and how do I allow one more without breaking the rest?**

By default, the allowed ranges are the RFC 1918 private ranges. When a route points to an address outside the allowed ranges, add the narrowest range that covers it to `upstream.allowed_ips` in the proxy settings (under `gateway.config` in chart values, or in `config/mcp-proxy.yaml` on Docker Compose).

Watch out for how the list behaves: it replaces the default instead of extending it. A list that holds only the new range no longer allows the private ranges, and all routes share the setting. Include the ranges that your other MCP servers use as well.